# Worked example: a refactor that starts in plan mode

Dana maintains a billing library and wants Claude Code to propose changes before making them. Plan mode does that, so she sets `defaultMode` to `plan` in the repository's `.claude/settings.json`. Her terminal sessions in that project now open in plan mode. Her colleague Luis works in the VS Code extension, whose conversations don't take their starting permission mode from project settings. He sets `claudeCode.initialPermissionMode` to `plan` in his VS Code user settings; remote settings would also work.

Dana asks Claude to split a large module into three. Claude reads the code, writes a plan, and asks how to proceed. The plan omits the tests, so she picks **No, keep planning** and says so. The session remains in plan mode while Claude revises.

The second version is complete, which leaves her choosing how to approve. **Yes, and use auto mode** would begin the work in auto mode, with a classifier model reviewing actions. **Yes, manually approve edits** would show her each edit for review. Because she has enabled the `showClearContextOnPlanAccept` setting, her list also has an additional entry at the top, which approves the plan and clears the planning context.

She selects **Yes, manually approve edits**. Plan mode ends, the session changes to the permission mode that this option describes, and Claude starts on the first file.

Dana never named the session, so accepting the plan gives it a generated title drawn from the plan. Had she named it earlier, her name would have stayed.